Some NDA problems can be fixed mechanically by striking, deleting, or replacing a word or phrase, and only those actions belong in a triage's Executive Summary. Others need new language, a restructured clause or substantive new provisions, and Claude is instructed to leave those alone and write "Section [X] — route to Legal for review." The rule that separates the two kinds is called the complexity filter, and it appears in the nda-review skill of Anthropic's commercial-legal plugin.